# Linked Billing in the Claude Console

Some third-party apps run Claude on a customer's behalf, and a customer may have shared an API key with such an app. Linked billing offers a different arrangement. An administrator of a Claude Console organization, meaning a member with the Admin or Billing role, links the organization to the app, and the organization pays Anthropic directly for the Claude usage that happens there. The feature is in beta, and not every app offers it yet.

**What the app receives.** The administrator approves a connection instead of handing over a credential. Neither the organization's API key nor the user's Claude password ever reaches the app.

**Where the requests run.** The app calls Claude from its own organization, and only the bill goes to the linked one. As a result, controls configured in the linked organization have no effect on these requests. That includes IP allowlists, encryption keys, and data retention settings, zero data retention among them. Linking changes how the usage is billed and nothing more: the terms and data arrangements that govern the organization's use of Claude in that app stay as they were.

**Who sends the bill.** Anthropic bills the linked usage, not the app. The charge goes to the organization's prepaid balance or invoice, and four sources can cover it:

- credit the organization has purchased (the prepaid balance)
- the invoice, for organizations billed monthly
- billing corrections from Anthropic
- credits written into the organization's agreement

Some promotional credits can't be used. If the app sells a subscription of its own, the app bills that fee separately.